**A plan for shipping video on several platforms**

Hana is a technical program manager at a virtual events company. She must write the delivery plan for attendee apps on Android, iOS, macOS, and Unity, all using the Zoom Video SDK, and she needs an ordered outline that four teams can follow.

The Zoom plugin for Claude, in Anthropic's knowledge-work-plugins repository, recommends a four-step delivery model in its guide "Native Video SDK Multi-Platform Delivery":

1. Standardize the backend token service contract (`sessionName`, `userName`, role/claims).
2. Keep the platforms' session state machines consistent (init -> join -> media -> leave).
3. Version-lock each platform release and run compatibility checks before rollout.
4. Maintain per-platform fallback plans for renamed or deprecated APIs.

These steps serve the guide's aim of one product experience with token auth, session behavior, and upgrade policies aligned. The first concerns tokens, the second sessions, and the last two releases and API changes.